**WeWeb plugin: table and data tools**

The WeWeb plugin, listed in the Claude marketplace for building WeWeb projects using Claude, names these tools for tables and data:

```
addRowToWeWebTable
addWeWebTableColumn
addWeWebTableConstraint
createTableView
createTableIntegration
createTableViewIntegration
```

The three names beginning with "add" refer to adding a row, a column and a constraint to a WeWeb table. The three beginning with "create" refer to a table view, a table integration and a table view integration.